**The evaluation cell in the Claude knowledge graph notebook prints "raw" scores and a "resolved" recall. Aren't those the same entities? What's the difference?**

They are the same entities, scored at two stages. The evaluation cell in the Claude Cookbook knowledge graph guide first compares the raw extractor output with the hand-labeled gold set. It then maps each name through `alias_to_canonical`, the lookup from the entity resolution step that turns a variant name into its canonical one, and scores again:

```python
resolved = {
    norm(alias_to_canonical.get(e["name"], e["name"]))
    for e in raw_entities
    if e["source_doc"] == doc_title
}
```

`norm` lowercases and strips a name and applies the scorer's alias map, loaded from `alias_map.json`. Resolved recall climbs when the resolver chooses a canonical form that the alias map knows or that matches gold verbatim.